**I've got the logs from a failed Claude Enterprise MCP tunnel request. Should I start by debugging my MCP server?**

Routing to your server is the last of three points, and you check them in order. First comes the tunnel client's connection to Anthropic. Second is the TLS handshake between Anthropic and the proxy. Third is the proxy's routing to your MCP server. If the logs show nothing for the request, do the organization, certificate, and route checks in the troubleshooting case "Adding the connector fails, or no tools appear." Research preview tunnels in claude.ai need release 3.0.0 or later for these steps.